`src` is the required string field of the `Icon` type in the Model Context Protocol (MCP) 2026-07-28 schema. It holds a standard URI pointing to the icon resource, which may be an HTTP/HTTPS URL or a `data:` URI with Base64-encoded image data. Consumers SHOULD take steps to ensure that URLs serving icons are from the same domain as the client/server or from a trusted domain. They SHOULD also take appropriate precautions with SVGs, because SVGs can contain executable JavaScript.

```json
{ "src": "https://example.com/icon.png" }
```